**Hi! I'm mostly curious about how Claude usage differs from place to place. Which parts of the Economic Index plugin should I be looking at for geography?**

Five tools in the Anthropic Economic Index plugin deal with places. For countries, there is a pair: `econ_index_list_countries` and `econ_index_get_usage_by_country`. Subregions have a matching pair, `econ_index_list_subregions` and `econ_index_get_usage_by_subregion`. To put regions next to each other, the tool is `econ_index_compare_regions`, which corresponds to the plugin's side-by-side regional comparisons. All five query the Anthropic Economic Index, the public dataset of Claude usage measured from Claude conversations, and the plugin's access is read-only.